`max_items` is an optional Number argument of `anthropic_beta_skills`, the skill-listing data source in the Anthropic Terraform provider (public beta). It sets the maximum number of items to fetch. Leaving it unset fetches all items, and setting it to 0 has the same effect. The block below fetches no more than 25 skills.

```hcl
data "anthropic_beta_skills" "limited" {
  max_items = 25
}
```